**Which organization a piece of TRES feedback comes from**

To attach an organization to feedback about the TRES Finance plugin for Claude Code, Claude is directed to make an argument-free call to the TRES MCP tool `get_viewer` and read the organization name from what comes back. A failed call does not end the process: the submitter is recorded as `"Unknown org"` and the flow carries on. This lookup opens Step 1, Identify Submitter, of the `tres-request-skill-update` skill.